"Marcus, Thursday 3/12: clocked in 6:40 AM, never clocked out. Hours unknown. What did he work?" That sample question shows how an unclosed shift is put to a business owner, and an unclosed shift is always flagged. Three related punch faults also prompt a question: a clock-out lacking its clock-in, a shift lasting only a few minutes (probably a double-tap), and two entries for one person that cover the same time, which are never combined. These four checks belong to the payroll-prep skill in Anthropic's Small Business plugin.